**If I strip out the web tool config to please our gateway, what happens to existing agents? I assumed they'd all throw errors so I'd know which ones to fix. We're taking self-hosted Claude Managed Agents off 0.16.0.**

Only some will fail visibly. For an upgrade from 0.16.0 or earlier where an `anthropic-messages` model gateway rejects web tools, the fix is to delete every `web_tools` setting; otherwise, model calls from the new release can fail.

After that, agents fall into two groups. An agent that names a web tool and leaves it on is refused by your server. All other agents lose the web tools silently, with no error at all, so errors won't give you a full list of what changed. Make the deletion in the new release's files.